Between lunch and dinner, a food-truck owner dictates requests to an assistant that looks after her ordering scripts. What she says is usually some form of "it's broken again", and the developer forwards those words to Claude unchanged.

Claude works on her scripts with the text editor tool (`str_replace_based_edit_tool`), which lets it view and modify files through the Messages API while the application runs each command. Prompts for this tool should say what file to examine or what issue to address, since clear context helps Claude identify the right files and make appropriate changes. "Can you fix my code?" is the less helpful kind of request. A better one names both file and problem: "There's a syntax error in my primes.py file that prevents it from running. Can you fix it?" The developer can have the assistant ask which script failed and how, then build the prompt from her answers.